**Organization-allowed domains that bypass a Claude Code environment's level**

When a Claude Code cloud session connects to a domain that its environment's network access level wouldn't allow, even at **None**, the organization may have allowed that domain elsewhere. Outside the unified HIPAA configuration, some organization-allowed domains are reachable through the agent proxy, a path that doesn't go through the session's network allowlist. The place to look for them is **Organization settings > Claude Tag**, in the **Everywhere** settings.